A wedding planner has a venue, three hotels and a rehearsal restaurant, and she wants guests to see how long each drive takes and which hotels lie within a short trip of the venue. She does not write code. With the Mapbox connector from the Claude marketplace, she describes in words the map, dashboard or location app she wants, and Claude builds it with live Mapbox data. Mapbox's listing names the range of work covered: finding addresses, planning driving routes, calculating travel times, and computing reachability areas, which are the regions that can be reached within a given travel time. Her request touches all four, since she needs addresses found, routes drawn, drive times listed and a reachable zone shown around the venue.